While building an automation that runs Claude Code without the interactive terminal, a tooling developer used to kill and relaunch the process after each edit to her extension code. That workaround became unnecessary with Claude Code 2.1.321, released on November 9, 2026. The release changed headless sessions so that they reload mods (extensions that hook into Claude Code) stored in `.claude/skills` when the mods' files change. She can now save an edit and let the running headless session pick it up. Someone who would rather have a long run ignore edits made partway through can turn the reloading off by setting an environment variable before launching the session:

```
CLAUDE_CODE_PLUGIN_DIR_WATCH=0
```

Without that setting, reloading on file changes is the behavior of headless sessions from 2.1.321 on.